Each morning at a crop-planning software company, a platform engineer tries to work out what the latest automated session review cost. He counts the sessions on their self-hosted Claude Managed Agents server and multiplies by a rough guess per session.

Self-hosted Managed Agents displays the number for him. The review he is tracking is risk detection, which runs checks over agent sessions, and administrators see the last completed check's cost on the **Risk detection** page. He needs to be an administrator, or ask one, to view it there.

The figure describes the most recent check that finished. Just after the first check, it reflects a review of sessions from the last 28 days. After a daily check, it reflects new and changed sessions since the previous check. The bill itself comes from the server's inference provider, which charges for the Claude Haiku 5.5 calls that reviews make.